`deconvolve_spatial` returns three objects: the annotated spatial AnnData, the CondSCVI reference model and the DestVI spatial model. The function is the complete DestVI deconvolution pipeline in the scvi-tools skill of the Bio-Research plugin (anthropics/knowledge-work-plugins). Before returning, it writes to `adata_spatial.obs` one `prop_{cell type}` column for each cell type in the single-cell reference, and a `dominant_type` column naming the highest-proportion type at each spot.

```python
cell_types = adata_ref.obs[cell_type_key].unique()
for ct in cell_types:
    adata_spatial.obs[f'prop_{ct}'] = proportions[ct]

prop_cols = [f'prop_{ct}' for ct in cell_types]
adata_spatial.obs['dominant_type'] = adata_spatial.obs[prop_cols].idxmax(axis=1)
adata_spatial.obs['dominant_type'] = adata_spatial.obs['dominant_type'].str.replace('prop_', '')
```